Telling a Claude Managed Agents (beta) agent what to build and how it will be graded takes one small payload. The task goes in a string called `description`, the criteria go in the required `rubric`, and an optional integer, `max_iterations`, limits the revision loop. The fourth field, `type`, identifies the event as `"user.define_outcome"`. As a Python dict:

```python
{
    "type": "user.define_outcome",
    "description": "Build a DCF model for Costco in .xlsx",
    "rubric": {"type": "text", "content": RUBRIC_MD},
    "max_iterations": 5,
}
```